# Questions admins ask about where Claude Tag's federated connections work

**Can a person use a federated connection in a direct message with `@Claude`?**

No. In Claude Tag's **Federated agent access**, the token names the organization's agent identity, under which Claude acts in agent sessions such as a Slack channel. A direct message is a personal session that runs under the individual's own account, and it has no agent identity.

**Is there a switch that allows personal sessions?**

There is none. Federated connections are limited to agent sessions.

**How do I cut off a gateway right away?**

Find its row in the **Gateways** table, click **Remove**, and confirm with **Remove gateway**. Claude's use of the gateway ends at once.

**Does removal delete the connection from its bundle?**

It doesn't. The connection stays in the bundle in a non-working state, and requests through it produce "request blocked: this credential's audience isn't registered as a gateway for this organization" for as long as the gateway is unregistered.

**What brings the gateway back?**

Go to the **Gateways** section, click **Connect a gateway**, and type the address it had before. Registering that same address restores the connection that was waiting in the bundle.

**Why is my bundle missing from the list when I reconnect?**

The bundle step shows only bundles that the gateway isn't part of. Because the restored connection never left its bundle, that bundle is left out of the choices.

**Who can make these changes?**

An organization Owner can, and so can an admin with full Claude Tag management permission.